A site reliability engineer asked Claude Code to work through a list of config cleanups and stepped away. When he returned, the turn had ended early with tasks still undone, and no permission prompt was waiting for him.

One cause to check involves auto mode, the Claude Code permission mode in which a classifier reviews actions instead of the user. When that review runs as server-side classifier review, the server is expected to return a safety verdict. If responses repeatedly come back without a verdict, Claude Code can stop the turn.

This differs from ordinary repeated blocks. When the classifier does return verdicts and blocks 3 actions in a row or 20 in total, auto mode pauses and Claude Code prompts the user, and approving the prompt resumes auto mode. Missing server verdicts can end the turn instead.